**We have a coordinator in front of the agent that got flagged. Can I leave it alone?**

*I've applied the risk detection fix to the agent in our self-hosted Claude Managed Agents setup. The coordinator itself was never flagged, so I assumed it was out of scope.*

That depends on whether it pins a version. If the coordinator is pinned to the agent's old version, it needs to be updated as part of the cleanup, flagged or not. The same goes for any client that pins the old version. Look through your coordinators and clients for those pins and update each one you find. Do this alongside the work on existing sessions, which keep their original tools until you update those tools or archive the session. Archiving is irreversible and can lose the session's files.